Someone who holds the Billing role in a Claude organization, meaning an organization account with Anthropic, falls under the same Claude Platform OAuth (beta) term as someone who holds the Admin role. Either role is enough to qualify. The term for such a member is administrator, so a person with Billing but not Admin still counts as one within Claude Platform OAuth.